# The Protocol Summary in the clinical-trial-protocol skill

The clinical-trial-protocol skill in Anthropic's anthropics/healthcare GitHub repository is a Claude Code skill that drafts preliminary clinical trial protocols for drugs and medical devices. Its Step 2 subskill, "Clinical Protocol Foundation", tells Claude to generate protocol Section 1, titled PROTOCOL SUMMARY, at a target length of 150 lines. Three components make it up, and each takes a different form.

**1.1 Synopsis (50 lines).** The Synopsis is a two-column table headed Field | Content. It has 12 rows, in this order: Title, Short Title, Protocol Version and Date, Study Description, Objectives, Endpoints, Study Population, Phase, Description of Sites, Description of Study Intervention(s), Study Duration and Participant Duration.

**1.2 Schema (30 lines).** The Schema is a flow diagram written in text that traces how the study progresses. It must show the screening period with its duration and key activities, then randomization with an allocation ratio such as 1:1 if the study is a randomized controlled trial (RCT). Each study arm appears with its label, target enrollment, intervention details and treatment duration. Key time points are labeled (Baseline, Week 4, Week 12, End of Treatment, Follow-up visits), followed by the follow-up period with its key assessments and a marked study end.

**1.3 Schedule of Activities, or SoA (50 lines).** The SoA is a table of 15 columns and 20 rows that sets procedures against visits. Its columns are Procedures, Screening (Day -28 to -1), Baseline/V1 (Day 1), Treatment Visits (V2-N with timing ± windows) and Follow-up Visits (± windows).

According to the skill's README, a generated protocol is preliminary and does not constitute official FDA or IRB determination or approval.